**Design note: the cost of shared storage for MCP elicitation**

*Context.* An MCP (Model Context Protocol) server runs as several instances behind a load balancer. When a tool sends an elicitation request, meaning a server-initiated request for user input during a tool call, the reply may reach a different instance than the one running the call. A database that every instance can read, such as PostgreSQL, Redis or DynamoDB, lets the instances match the reply to the call. MCP proposal SEP-2322 (Multi Round-Trip Requests, created 2026-02-03) assessed this option. That proposal is Final and preserved as a historical record, so the current specification governs actual requirements.

*Cost.* The layer is extremely expensive. Ephemeral tools, which keep no state on the server, are hit hardest, since something like a weather tool may not have one to begin with.

*Reliability.* The store becomes a critical dependency and a potential single point of failure. Avoiding that calls for high availability, replication and backup mechanisms.

*Scale.* It turns into a bottleneck that limits horizontal scaling. Running in several geographies forces a choice between expensive global replication and sticky routing.

*Operations.* Horizontally scaled deployments need distributed locking or consensus protocols. Garbage collection logic must also decide when shared state can go. Aggressive cleanup lowers the storage bill but shortens the time users have to respond, and gentler cleanup suits slow users at a higher storage cost.

*Developer experience.* The tool implementation itself has to integrate with the store. When the proposal was written, the MCP SDKs offered no hooks for this kind of storage integration, which made in-line code through the SDKs very hard to write.